**Q: My Zoom WebSocket listener runs all day. What's a sensible way to swap in a new token before the old one dies?**

The Zoom plugin's WebSocket guide, in Anthropic's knowledge-work-plugins repository, shows a `refreshTokenIfNeeded()` method on a `ZoomWebSocketClient` class. It requests a new token when no expiry has been recorded yet or when the token is within a 5-minute buffer of expiring. It then stores the new expiry time, and if a socket already exists, it closes that socket and reconnects with the new token. Here `getAccessToken` is the guide's helper that fetches a Server-to-Server OAuth token, and `connect()` opens the socket.

```javascript
async refreshTokenIfNeeded() {
  const now = Date.now();
  const bufferTime = 5 * 60 * 1000; // 5 minutes before expiry
  
  if (!this.tokenExpiry || now >= this.tokenExpiry - bufferTime) {
    const { accessToken, expiresIn } = await getAccessToken(
      this.accountId, this.clientId, this.clientSecret
    );
    this.accessToken = accessToken;
    this.tokenExpiry = now + (expiresIn * 1000);
    
    // Reconnect with new token
    if (this.ws) {
      this.ws.close();
      await this.connect();
    }
  }
}
```